# Message flows in MCP Streamable HTTP (revision 2026-07-28)

The Model Context Protocol (MCP) Streamable HTTP transport carries JSON-RPC messages between a client and a server through one URL, the MCP endpoint. Revision 2026-07-28 of the protocol builds three patterns on that endpoint.

**Request and response.** A client sends each request as a separate HTTP POST. The server decides the reply format one request at a time: `200 OK` with `application/json` and a single JSON object, or a Server-Sent Events (SSE) stream that belongs to that request alone. Clients must support both. When a `tools/call` is streamed, the server may emit related notifications such as `notifications/progress`, then sends the JSON-RPC response, and the stream closes. A POSTed JSON-RPC notification that the server accepts gets `202 Accepted` with no body, although this revision of the core protocol defines no client-to-server notifications over Streamable HTTP.

**Input from the client.** Sometimes the server needs sampling, elicitation or roots, for example an LLM completion or user input. It does not issue a JSON-RPC request of its own. Under Multi Round-Trip Requests (MRTR), it answers with an `InputRequiredResult` whose `inputRequests` name what it needs, such as `elicitation/create`. Versions `2025-03-26` through `2025-11-25` differed here, because servers could send such requests on SSE streams.

**Change notifications.** A client that wants to hear about server-side changes POSTs `subscriptions/listen` with a notification filter. The reply is a long-lived SSE stream limited to the types the client opted in to, for instance `notifications/tools/list_changed` or `notifications/resources/updated`. Request-scoped messages such as `notifications/progress` travel only on the stream of the request they concern.